Members of an organization can have pending requests to enable an MCP (Model Context Protocol) connector, and an admin either approves or dismisses them. The Claude Compliance API logs that outcome in the activity feed at `GET /v1/compliance/activities`. The record reports a `decision` of `"approved"`, `"dismissed"` or `"unspecified"`, together with a string named `mcp_server_id` and a number named `resolved_count`. Records of this kind have the type `admin_connector_request_resolved`.